**Q: Comparing Claude configs on cost: dollars or ratios?**

Ratios, provided both configurations were costed on the same billing basis. The billing basis is the accounting behind the number, for example your eval harness's token ledger or the way the Claude API bills. These can treat prompt cache reads and writes differently, so the absolute cost of one run can shift materially depending on which you use. A ratio between two model × effort combinations priced the same way is more robust than either absolute figure, since the two are compared like-for-like. Label each combination's basis so that a harness figure never gets divided by an API-billed one, and verify the ledger's cache pricing before you quote dollars.